**Do I need to say *why* a change will save money before testing it on my Claude agent, or is measuring the spend enough?**

You need the why. In an eval-driven cost-reduction search, every candidate change carries a predicted mechanism, the specific cause of its saving, and the mechanism gate checks that the measurements show it. Suppose you predict "this edit removes duplicate lookups." That has to appear as fewer tool calls; a lower bill alone does not confirm it. Write the prediction before the run, then look at the measurement it implies along with the cost. The mechanism gate sits beside the quality-band and cost-margin gates, and the change is adopted only when all three pass.